An elevator repair firm wants two things from its agent: a reference wiki assembled from service manuals, and lessons pulled from earlier troubleshooting conversations. The developer is hunting for working code to start from. Two complete examples pair memory stores with dynamic workflows in Claude Managed Agents (beta, header `managed-agents-2026-04-01`), where the agent writes a program that the server executes in the background as a workflow run.

For the wiki, the "Knowledge wiki with a dynamic workflow" quickstart on GitHub shows a run building a wiki in a memory store from source documents: https://github.com/anthropics/claude-quickstarts/tree/main/managed-agents/knowledge-wiki

For the lessons, the Claude Cookbook recipe "Dreaming with a dynamic workflow" shows a run distilling past session transcripts into a memory store: https://platform.claude.com/cookbook/managed-agents-cma-dreaming-with-a-dynamic-workflow

Dynamic workflows rely on the `multiagent_20261001` type, which isn't available on Amazon Bedrock.